# Design note: two ways to replace a connect token on a Helm MCP tunnel

A connect token is the credential that a cluster or host uses to connect to a Claude Enterprise MCP tunnel. Once a leaked token is revoked, every cluster that used it stays disconnected until it has a replacement. An Owner (Owner or Primary Owner) creates one token under **Connect tokens** per affected cluster or host and passes it along through the organization's secrets manager. The engineer who runs the tunnel stack then deploys it. On Helm, the method depends on who writes the token into Kubernetes.

**The engineer stores the token.** The Secret itself is swapped. The engineer notes the current name in `tunnel.connectTokenSecret` in `values.yaml`, puts the new token in a newly created Secret, points `tunnel.connectTokenSecret` at the new name, and applies the change. The old Secret still contains the leaked token, so its name must never be set again, and no rollback may go to a revision that names it.

**A secrets tool writes the token.** The existing Secret stays. The tool writes the new token into it, and the engineer confirms that the Secret holds the new value. The leaked token must never be written back. To restart the pods, the engineer gives `tunnel.tokenVersion` any new value and applies the change.

| | Engineer stores it | Secrets tool writes it |
|---|---|---|
| Secret | New one | Existing one |
| Value to change | `tunnel.connectTokenSecret` | `tunnel.tokenVersion` |

Both methods wait for the same condition after the change is applied: no old pod remains and each new pod is Ready. On Helm, a Ready pod is one that is connected to Anthropic. Installs managed with Argo CD or `kubectl apply` (including Kustomize) follow these Helm instructions wherever their tool has none of its own.